Commits, pull requests, sessions, artifacts and line changes from a member's Claude Code use are available to Claude Enterprise organizations through `GET /v1/organizations/analytics/users` (List User Activity in the Claude API), given a `read:analytics` key. The fields are `commit_count`, `pull_request_count`, `distinct_session_count`, `artifacts_created_count` and `lines_of_code` with `added_count` and `removed_count`, all under `core_metrics`. Accepted and rejected actions are kept per tool: `write_tool`, `edit_tool`, `multi_edit_tool` and `notebook_edit_tool` each carry `accepted_count` and `rejected_count` under `tool_actions`. Both groups belong to the `claude_code_metrics` object.